**Q: What does the How We Claude Code workshop actually cover?**

How We Claude Code, a workshop in Anthropic's anthropics/cwc-workshops repository, walks through an AI-assisted product development workflow in three phases. The path begins with an open-ended idea and turns it into a written spec. From the spec it moves to a set of design explorations. It ends with a runnable React app whose components can be verified at runtime, meaning they can be checked while the app is running. Each phase has its own folder: `phase-1-exploration/`, `phase-2-planning/` and `phase-3-verify/`. The material is a workshop sample that is not maintained.